**Q: My understanding is that the litigation-legal cold-start interview writes part of the config early instead of holding everything until the end. Correct?**

Yes. The `/cold-start-interview` skill in the litigation-legal plugin (anthropics/claude-for-legal) tells Claude to write three sections into the plugin config immediately after the opening of the interview, and to add a fourth:

```
## Role
## Who's using this
## Available integrations
## Outputs
```

The `## Outputs` section carries the work-product header rule, following the CLAUDE.md template. The config in question is the practice profile at `~/.claude/plugins/config/claude-for-legal/litigation-legal/CLAUDE.md`. Downstream skills read `## Role` to choose defaults, and the `--check-integrations` flag refreshes the `## Available integrations` table later without re-running the full interview.